A program manager at a telecom must write the risk list for a plan in which every team builds its own agent and a central team coordinates them. Anthropic's October 22, 2026 article "Building agents: When to fold subagents into your main agent loop" names five failure modes of that design in large organizations:

- **Context management:** someone must decide what context agents exchange, and details often get lost.
- **Subagent sprawl:** companies end up with hundreds of overlapping subagents (separately instructed agents under a coordinator), with no enforced standards and no specific owner.
- **The Frankenprompt:** every team adds a sentence to the system prompt, producing conflicting rules and no consistent voice.
- **Unvetted, overly localized evals:** each team's tests are over-optimized for its subtask, no one owns the whole set, and leadership decides on watered-down scores.
- **Latency:** the multi-agent architectural complexity adds latency.